**Q: Zoom Meeting SDK raw data types. What are the options?**

There are two, as shown in the Windows Meeting SDK guide of the partner-built Zoom plugin for Claude (anthropics/knowledge-work-plugins). The `RawDataType` enum defines `RAW_DATA_TYPE_VIDEO`, explicitly set to 0, for video frames, and `RAW_DATA_TYPE_SHARE` for screen share frames.

```cpp
enum RawDataType {
    RAW_DATA_TYPE_VIDEO = 0,  // Video frames
    RAW_DATA_TYPE_SHARE       // Screen share frames
};
```

The type is passed together with a user ID when a renderer subscribes to that user's frames. For a shared screen, the guide's example subscribes an `IZoomSDKRenderer` like this:

```cpp
err = g_shareRenderer->subscribe(userId, RAW_DATA_TYPE_SHARE);
```